Yusuf teaches high school chemistry and codes in his spare time. For a study helper built on the Claude API, he split his course notes into pieces and converted every piece into a long list of decimals. The conversion was quick, yet a student's question still retrieves nothing, because the lists just sit in memory.

The pieces are chunks and the lists are text embeddings, numerical representations of meaning that he generated with VoyageAI. What remains is comparing embeddings to determine which chunks are most similar to the user's question. That comparison forms the core of semantic search in a RAG (retrieval-augmented generation) pipeline. Yusuf generates an embedding for the student's question as well, compares it with the embedding of each chunk, and selects the most similar chunks as the relevant content. Generating embeddings is straightforward, and the real challenge is using them effectively.